On a subtitle-cleanup service for indie filmmakers, the engineer keeps one spreadsheet of timings and another of Claude API charges. Last month he picked the quickest setup from the first sheet and discovered its price only afterwards. Turnaround and margin both matter to the business.

The claude-api skill's `latency-optimize` workflow, which shortens time per completed task, handles this case with a reporting rule: when time and money both matter, every table carries a latency column and a cost column. He runs `/claude-api latency-optimize`, states that spend counts too, and reads each candidate's seconds beside its dollars in the same row.

The workflow reports quality together with those two figures. Where a result depends on paying more, it also shows what the changes that add no cost achieve on their own. Tables go in a report file when the work produces one, and the chat stays short.